Which workspace was active in the Claude Console on the day the tunnel was made? The answer tells you where to go when you want to archive it, because that workspace owns the tunnel. MCP tunnels, a Claude Platform research preview (access by request) that connects to MCP servers on a private network, are each tied to a workspace in this way. Ahead of the irreversible **Archive** step, select the owning workspace with the control in the sidebar called the workspace picker.